A construction firm's developer is planning a quarterly review of Claude spend per building site, where each site has its own claude.ai project. The plan is a single request covering three months.

That range is too long. A Usage and Cost Analytics API request grouped by project, by project tag (a label such as `cost_code` on a project) or by both can cover 31 days at most. The same ceiling holds when the request adds a project or project tag filter, sets `time_bucket_width` to `1d` for daily rows, or goes to the usage endpoint for token counts.

A calendar month fits, so the developer can request each month separately, changing both dates every time. November 2026 runs from `starting_at` of `2026-11-01T00:00:00Z` to `ending_at` of `2026-12-01T00:00:00Z`.

Shorter time buckets and other dimensions have separate limits. These groupings are in beta, for Claude Enterprise organizations with access to project tags.